If a developer's coding sessions never show up in exports from Anthropic's Compliance API, two things are worth checking: the credential in use and the route the usage takes. Authenticating with a Claude Console Developer API key places the usage outside the Compliance API. Running it through a cloud platform, whichever one it is, has the same effect. Both exclusions apply to Claude Code.